For an agent to learn from human feedback, it needs somewhere to capture that feedback, review it, and record what it learned. One approach uses skills as that substrate, with feedback signals becoming skill updates. This method appears under the topic "Self-improvement loops with skills" in the on-demand claude.com webinar with Warp's Zach Lloyd and Anthropic Applied AI, titled "How Warp builds self improving agents on Claude".